# Onboarding memo: why our Python service has no refusal retry loop

Welcome to the team. You will notice that none of our handlers retry when Claude refuses a request. That job belongs to client-side fallback, a beta feature of the Claude SDKs, and it lives in one file:

```python
from anthropic import Anthropic, BetaRefusalFallbackMiddleware

client = Anthropic(
    middleware=[BetaRefusalFallbackMiddleware([{"model": "claude-opus-4-8"}])],
)
```

`BetaRefusalFallbackMiddleware` is SDK middleware, which means code that runs around each request. We attach it when the client is built, and from then on it covers everything that this client sends. The argument is the fallback list, where every entry is a dict with a `model` key. The first model to try is absent from that list on purpose, because each request names it.

Handlers have one obligation. The middleware is in beta and handles calls to the beta Messages methods, so write your calls like this:

```python
response = client.beta.messages.create(
    model="claude-opus-5-5",
    max_tokens=1024,
    messages=[{"role": "user", "content": "Explain how a stack canary works."}],
)
print("Served by", response.model)
```

Should `claude-opus-5-5` refuse, the middleware sends the original request to `claude-opus-4-8`. With a longer list it would move from entry to entry until a model answered or the list ran out. Nothing is raised when every model declines: the handler receives the last refusal as its response and has to deal with it.

When you log a reply, record `response.model` and not the model that you asked for, since the two can differ. The response also carries `fallback` blocks that mark where one model handed over to another, the same convention that server-side fallback follows.